The hiring-screener skill in Anthropic's Small Business plugin warns against inventing a reason when declining a job candidate. Saying "We went with someone with more experience" when that is not what happened is, in the skill's words, a lie the candidate may be able to check, and the kind that circulates. A true, specific reason is worth giving when it is genuinely useful and factual, such as a missing certification paired with an invitation to write back after earning it. The skill calls that honest and actionable, and says it keeps a good person available.